**Getting your terminal back while Claude Code keeps working**

A Claude Code session does not have to hold your terminal until its work is done. You can detach the whole session so that it continues as a background agent, and the command for that is `/background`. A different need is seeing what the current session has been doing in the background, including subagents (the helpers that handle side tasks Claude delegates) that have completed. That overview comes from `/tasks`.